**`client.post` for linking a Bedrock project to an EFS profile (Python)**

`client.post` sends a custom request from the Anthropic Python SDK. An Enterprise Frontier Safeguards (EFS) platform uses it to link an Amazon Bedrock project to an end customer's user profile, because the SDK has no method for that beta endpoint. The call passes `cast_to=object`, a `body`, and the beta header inside `options`, with an Organization Admin's credential.

```python
client = anthropic.Anthropic()

profile_id = "uprof_011CZkZCu8hGbp5mYRQgUmz9"

link = client.post(
    f"/v1/user_profiles/{profile_id}/providers/aws/bedrock_workspaces",
    cast_to=object,
    body={
        "workspace_arn": "arn:aws:bedrock:us-east-1:123456789012:project/proj_abc123def456",
        "application_token": os.environ["APPLICATION_TOKEN"],
    },
    options={
        "headers": {"anthropic-beta": "user-profiles-bedrock-workspaces-2026-10-21"},
    },
)

print(link)
```